**`Ctrl+F`, `Alt+↑`, and `Alt+↓` in agent view (Claude Code v2.1.288)**

`Ctrl+F` finds sessions by name in agent view, the research-preview Claude Code screen that lists background sessions in groups such as Needs input, Working, and Completed. `Alt+↑` and `Alt+↓` jump between those group headers. Both shortcuts arrived in Claude Code v2.1.288, which also noted that they and `Ctrl+R` could be rebound to other keys.